**Q: I've built plenty of chat apps, but tools are new to me. In a Claude API tool loop, what goes into the message history, in which role, and when? Tool output isn't something the user typed, so I figured it belongs under assistant.**

Tool results go in under the user role. The order in each pass is fixed. Claude's response is appended first, as an assistant message, before you check whether it asks for a tool. If it does ask, run the tools and append the result blocks as a user message before calling Claude again. In Python, with your own helper functions:

```python
response = chat(messages)
add_assistant_message(messages, response)
# break out of the loop here if no tool is requested
tool_result_blocks = run_tools(response)
add_user_message(messages, tool_result_blocks)
```

Because the append precedes the check, the final answer is recorded too.